Mei maintains a game studio's monorepo, where the root, the `engine/` folder and the `tools/` folder each hold instructions for coding agents. She has been pasting the folder-level notes into chat whenever work moves to another folder.

Claude Code v2.1.277 and later loads these files itself, provided that no `CLAUDE.md`, `.claude/CLAUDE.md`, or `CLAUDE.local.md` sits in her working directory or above it. Under the default setting, loading happens at two moments:

* **At session start**, Claude reads every `AGENTS.md` and `.claude/AGENTS.md` in the working directory and the directories above it.
* **During work**, Claude reads a subdirectory's `AGENTS.md` when it opens a file there with the Read tool, as long as that subdirectory has none of the three `CLAUDE.md` files of its own.

Starting from the root, Mei gets the root file at once, and `engine/AGENTS.md` arrives when Claude reads an engine file.